A freelance developer named Tomás wrote a bike-courier helper. When Claude requests the weather, his function returns a Python dictionary, and he has been pasting it into an ordinary chat message that begins "Here is the weather."

Tool use in the Claude API has a dedicated shape for this answer. Claude's request arrives as a `tool_use` block with an `id`, and the output goes back in a user turn containing a `tool_result` block whose `tool_use_id` is that `id`. Using the Python SDK with Claude Sonnet 5.5:

```python
tool_block = [b for b in response.content if b.type == "tool_use"][0]
tool_result = weather(tool_block.input["location"])
tool_result_turn = {
    "role": "user",
    "content": [
        {
            "type": "tool_result",
            "tool_use_id": tool_block.id,
            "content": json.dumps(tool_result),
        }
    ],
}
```

`weather` is his own function, and `json.dumps` turns its dictionary into a string. When extended thinking is on, this turn follows the earlier assistant turn, which is replayed unchanged with its thinking blocks.